At the end of a draft spec for a warehouse returns tool, an analyst has listed a dozen unresolved points. Half are answered earlier in the same document or in the ticket he was given, and reviewers are spending time on them anyway. Anthropic's product-management plugin, through its write-spec skill, says the open questions in a spec should be genuinely open: "do not include questions you can answer from context." Open questions are those that need answers before or during implementation. For the ones that remain, the skill asks that each be tagged with who should answer (engineering, design, legal, data or stakeholder) and marked as blocking, meaning it must be answered before starting, or non-blocking, meaning it can be resolved during implementation. The analyst would delete what the context already settles and label the rest.